**Q: Where do Claude Code skills go in a project, and do I have to write them all myself?**

According to the claude-automation-recommender skill in Anthropic's claude-code-setup plugin, skills are created at this path:

```
.claude/skills/<name>/SKILL.md
```

Not all of them need writing by hand, because some are also available via plugins, which are installable collections of skills. The recommender pairs five codebase signals with such skills. Building plugins calls for skill-development from the plugin-dev plugin. Git commits call for commit from commit-commands. React, Vue or Angular code calls for frontend-design from the frontend-design plugin. Automation rules call for writing-rules from hookify. Feature planning calls for feature-dev from the feature-dev plugin.